**Q: Can I give Claude Design to our designers first and everyone else later? Enterprise plan.**

Yes. On Enterprise plans, you can phase access to Claude Design using custom roles. The capability to use is called Design, and it's found under Artifacts. Include it in the role your designers hold, then extend it to other roles as the rollout proceeds.

Keep in mind that Claude Design is on by default on Enterprise plans, so plan the roles before you want broad use. Phasing gives a small group time to build and validate the organization's design system, which keeps projects on brand. Without a design system, people get functional but generic output.